The Atlassian connector for Claude includes four Confluence tools in its Claude marketplace tool list:

- `getConfluenceContent`
- `createConfluenceContent`
- `updateConfluenceContent`
- `searchConfluence`

The connector is Atlassian's Rovo MCP Server. Confluence is among the apps whose core tools Claude sees directly, and calls to these tools are recorded in the organization's audit log like every other tool call.